**Does the Claude Enterprise Plugins API insist on a zip, or will loose files do?**

Either works. `POST /v1/organizations/plugins` takes a `multipart/form-data` body, and its `files[]` field accepts two layouts. The first is one archive, in `.zip` or `.plugin` format. The second is a separate part for every file, where the part's file name is that file's path inside the plugin, for example `.claude-plugin/plugin.json` for the manifest. The loose layout depends on those paths. If the manifest part is called just `plugin.json`, the API does not find it. When your HTTP client gives you no control over a part's path, package the plugin as a single archive and send that.